Immediate authentication failures in a Zoom integration can come from two mistakes: picking an OAuth flow that does not fit the use case, or sending token requests to the wrong endpoint. The fix is to select the matching flow among S2S, User, PKCE and Device, and to use `https://zoom.us/oauth/token` as the token URL. This guidance opens the checks in the "REST API 5-Minute Preflight Runbook" of the partner-built Zoom plugin, published in Anthropic's knowledge-work-plugins GitHub repository.